A sharper follow-up prompt comes from a hard look at the previous answer. The user asks how good the output is, how relevant it is and whether it carries bias, and also assesses how the collaboration with the AI is going. Those conclusions are then carried into the next request. Claude Academy's course AI Fluency for Small Businesses gives this habit of evaluating responses and passing the judgment forward the name Discernment.